**Code review flagged my MCP response handling for "positional access." I index the first content block. Why is that risky?**

The first position has no fixed meaning. With the MCP connector's `mcp-client-2026-09-15` or `mcp-client-2026-11-21` beta header, a Claude Messages API response can open with `mcp_tool_listing` blocks, which record each server's tools. There is one per server that the API asked, and none for a pinned toolset, so `content[0]` differs between requests. Select blocks by `type` instead. In the Python SDK, where `first` is a response from `client.beta.messages.create` with an unpinned toolset:

```python
listing = next(block for block in first.content if block.type == "mcp_tool_listing")
print([tool.name for tool in listing.tools])
```

Find an `mcp_tool_result` block the same way, by comparing its `type`.